The Claude iOS app drew reports from early testers that Anthropic summarized in its May 1, 2024 announcement. According to Anthropic, those testers found the app exceptional for three things: brainstorming ideas on the go, getting quick answers to questions, and analyzing scenes and images from the real world. The assessment is the testers' own, as relayed by Anthropic at the app's launch.